**Q: I've got my client ID from Box and the secret script is rolled out. Now I'm lost in the claude.ai settings. Where do I actually register the Box server for our Claude Desktop users?**

For Claude Desktop on third-party inference, you register it in the Enterprise Admin Console:

1. Go to claude.ai and open **Organization settings**.
2. Open the **Connectors** page under **Desktop 3P**.
3. Under **Managed MCP servers**, click **Add → Blank**.
4. Fill in the entry, including the URL `https://mcp.box.com`, your Box client ID and the full path of the client secret helper script.
5. Click **Save changes**.

An entry holds one script path, so a fleet with both macOS and Windows devices needs one entry for each operating system.